**Workspace ARN format on Claude Platform on AWS? I assume the compartment ID goes at the end.**

The workspace ID goes at the end, not the compartment ID. A full workspace ARN looks like this:

```text
arn:aws:aws-external-anthropic:<REGION>:<AWS_ACCOUNT_ID>:workspace/<WORKSPACE_ID>
```

`<WORKSPACE_ID>` starts with `wrkspc_`, which gives you a quick way to check that you have the right value. The two identifiers have separate places in an AWS KMS key policy for customer-managed encryption keys (CMEK). Full workspace ARNs go in the `aws:SourceArn` condition when you restrict every call to listed workspaces. Compartment IDs go in the `StringEquals` entry under `kms:EncryptionContext:anthropic:compartment_uuid`.